Engineering is a plugin listed in the Claude plugin marketplace, at claude.com/marketplace/plugins/engineering. Its listing describes it as a way to streamline engineering workflows and names five of them: standups, code review, architecture decisions, incident response, and technical documentation. The page offers an "Add to Claude" link and gives example prompts for four of these areas.